**Q: Claude Code suggested deploying from `main`, but we deploy from `release`. I figured corrections vanish when the session ends, so do I have to repeat this next week?**

You don't, if you phrase the correction the right way. Prefix it with "remember that…", like this:

```
remember that we deploy from the release branch, not main
```

Claude Code saves the fact to auto memory, where Claude keeps facts across sessions, and starts every future session knowing it. The phrase is useful whenever Claude misses something it should have known about your project. The next time you correct it on a project detail, begin with "remember that…" in place of a plain correction.